**What should my integration test assert to confirm that a Claude user really got unlinked?**

Check the body, because a successful status from `https://auth.claude.com/v1/oauth/revoke` isn't proof. When a sign-in connection (the link between your app and a user's Claude account) ends, its ID is listed:

```json
{
  "revoked_connection_ids": ["ocon_01HV9Z"]
}
```

Assert that `revoked_connection_ids` contains an ID. An empty list tells you that the request unlinked nothing: the connection might have ended already, or the token might not meet the sign-in revocation rules. In live code, when the list is empty and the link might still be active, unlink it in the Claude Console or have the user unlink your app on claude.ai. Signing in with Claude is a Beta Service, so the endpoint's behavior can change.